When a change to Claude's Slack settings is rejected with `409`, can an airline's operations dashboard safely show "nothing changed"? Its developer wants that label to be accurate for crew scheduling channels, some of which span several workspaces.

With the Claude Tag API, in beta for Claude Enterprise organizations only, the label is usually right: after a `409`, the API has made none of the requested changes. There are two exceptions.

* A setup request (Set Up Slack Channel) might have set the channel up. In that case it returns the error code `slack_channel_set_up_settings_conflict`.
* On a channel shared across workspaces of an Enterprise Grid, a change to the reply mode might have taken effect. Reading the channel shows whether it did.

The dashboard should check `error.details.error_code` after a failed setup, and read a shared channel again after a failed reply mode change, before it displays a state.